In "Building AI agents for the enterprise" (April 30, 2026), Anthropic described what the enterprises pulling ahead do differently. According to the article, they embed agentic AI in three places: how employees work, how processes run, and what products are possible. Anthropic also said these enterprises encode institutional knowledge into systems that compound over time, and that the returns they see are difficult for competitors to replicate.